Should a bookkeeping failure discard paid-for work? A genealogy site's developer watched a Claude worker finish analyzing the family-tree importer, only for the script to crash while saving the answer to a network drive that had disconnected.

Claude Platform's orchestration mode example (Python) treats its journal, a local JSON file of subagent results, as optional in both directions. The write in its `journaled` helper is wrapped so the computed value survives:

```python
except OSError as error:
    print(f"[journal] write failed: {error}", file=sys.stderr)
return result
```

Reading is equally forgiving:

```python
def _load_journal() -> dict:
    try:
        with open(JOURNAL_PATH) as file:
            return json.load(file) or {}
    except (OSError, json.JSONDecodeError):
        return {}
```

A file that cannot be opened, or that holds invalid JSON, counts as empty. The current run keeps its result; an entry that was never saved is simply computed again next time.